**Two Secrets in my MCP tunnel setup. Which is which?**

*New to Argo CD here. We use our own CA with the Claude Enterprise MCP tunnel stack, and I keep mixing up the Secrets.*

Tell them apart by name and purpose. One is created by the setup component to store the certificates, and it carries the same name as your Argo CD Application. The other is the Secret for your CA.

They need different care. Your CA's Secret must not appear in the Application's manifests, because a prune or a cascading delete could remove it from there. If the Secret that the setup component created is lost, run one full sync with `setup.skip: false`, then set the value back to `true`.